A developer finished experimenting in a separate git working copy and told Claude Code to leave it and throw the changes away. The folder is still on disk. Earlier she had handed a testing task to a helper agent, which has not finished in that folder.

The working copy is a worktree, and `ExitWorktree` is what Claude Code uses to leave one. Claude Code 2.1.359 (January 5, 2027) changed `ExitWorktree` to keep a worktree that a subagent or an agent team teammate is still using. This holds even with `discard_changes`, so asking to discard does not override the protection.

Her leftover folder is thus intended behavior on that version. When a worktree survives an exit, the thing to check is whether a subagent or a teammate from an agent team is still using it.